**`preferredNotifChannel`: `"auto"` versus `"terminal_bell"`**

`preferredNotifChannel` sets how Claude Code alerts the user about completed tasks and waiting permission prompts. Under the default `"auto"`, Claude Code sends a desktop notification when it detects iTerm2, Ghostty, or Kitty. In Terminal.app it rings the bell only when Terminal's audible bell is turned off, and in other terminals it does nothing. The value `"terminal_bell"` rings the bell character in any terminal:

```json
{
  "preferredNotifChannel": "terminal_bell"
}
```